**Where do I see how often our people max out their Claude Enterprise limits?**

Go to Organization settings > Usage. The Usage page opens with the time at limit view, which shows how often members are reaching their spend limits. The figure is time at limit per active seat for the current month, given both for all members and for your power users, defined as the top 10% by spend. It is plotted against prior months and includes a forecast.

The view also names the group or limit type that accounts for the most time at limit, which tells you where to look first if the number seems high.